A brand's voice stays the same whichever channel carries it and whoever is reading, according to the guideline template in Tribe AI's Brand Voice plugin for Claude Cowork. To pin that constant voice down, the template matches every attribute the brand claims with an opposing quality it should steer away from. These pairs are set out row by row in a two-column table titled "We Are / We Are Not", which the template treats as the foundational anchor of the brand's identity.